**Creation time decides where a credential's secret sits**

Two vault credentials on the same self-hosted Claude Managed Agents server can have their secrets in different places. One was created on Monday, and its secret went into the database, where it remains. The other was created on Friday, and its secret isn't in the database at all. The difference is a configuration change made midweek that affects only credentials created afterward: the operator configured a secret manager, which now receives each new secret.